Tomasz maintains a general help assistant for a hobby electronics shop. He has started writing a list of trigger words such as "latest" and "new release" so that his code can guess when a customer's question calls for a look at the internet. The list keeps growing and still misses cases.

With Claude's built-in web search tool in the Claude API, that guessing is unnecessary. Tomasz includes the tool's schema in the `tools` array when making API calls, and Claude automatically decides when a web search would help answer the user's question. In Python, the array can hold just this schema:

```python
tools = [
    {
        "type": "web_search_20250305",
        "name": "web_search",
        "max_uses": 5
    }
]
```

Before this works, the shop's organization must enable the Web Search tool in the settings console at https://platform.claude.com/settings/capabilities.